# Worked example: undoing an agent's edits after the run ends (Python, Claude Agent SDK)

Suppose an agent built with the Python Claude Agent SDK adds doc comments to `utils.py`, and you want to decide afterwards whether to keep them. File checkpointing handles this with two saved values: a checkpoint ID (the UUID of a user message, which serves as the restore point) and a session ID.

**First connection: run and record.**

```python
options = ClaudeAgentOptions(
    enable_file_checkpointing=True,
    permission_mode="acceptEdits",
    extra_args={"replay-user-messages": None},
)
checkpoint_id = None
session_id = None

async with ClaudeSDKClient(options) as client:
    await client.query("Add doc comments to utils.py")
    async for message in client.receive_response():
        if isinstance(message, UserMessage) and message.uuid and not checkpoint_id:
            checkpoint_id = message.uuid
        if isinstance(message, ResultMessage):
            session_id = message.session_id
```

Setting `enable_file_checkpointing=True` is what tracks the changes for rewinding. While iterating `client.receive_response()`, the code stores the UUID of the first `UserMessage` and ignores later ones. The session ID comes from the `ResultMessage`, and it is needed because a rewind after the run has finished works by resuming that session.

**Second connection: resume and rewind.**

```python
async with ClaudeSDKClient(
    ClaudeAgentOptions(enable_file_checkpointing=True, resume=session_id)
) as client:
    await client.query("")
    async for message in client.receive_response():
        await client.rewind_files(checkpoint_id)
        break
```

The new client keeps checkpointing enabled and points `resume` at the saved session. The empty prompt exists to open the connection. Inside the loop, `rewind_files()` restores the files and `break` exits straight away.

Both blocks run inside an `async` function, with `ClaudeSDKClient`, `ClaudeAgentOptions`, `UserMessage` and `ResultMessage` imported from `claude_agent_sdk`. Checkpoints are tied to the session that created them, so both IDs must come from the same session.